A woodworking-plans marketplace displays "You disconnected your Claude account" after a failed login renewal. One carpenter replies that she did no such thing; she only logged in again yesterday. The database turns out to hold two refresh tokens for her, and the job picked the older one.

In Sign in with Claude, which is in beta, a later sign-in with offline access ends the earlier tokens, so the older token had been replaced. A replaced refresh token fails with `invalid_grant`. An expired one does too, and so does one whose connection was unlinked. The code alone can't tell the developer which of these happened.

Two fixes follow. The marketplace stores only each user's newest refresh token, and its message stops naming a cause: "You're signed out. Please sign in again." That new sign-in requests offline access, and the user starts it if tokens live on each device.